**Q: My understanding is that Medgate didn't just hand Claude Code to developers, and that it sat inside some methodology from their consultants. Is that right?**

Yes. Medgate's Claude Code solution is built on the development framework of OWT, the consulting firm and Swisscom company that partnered with the telemedicine provider on its three-month pilot. According to Anthropic's case study, OWT's framework integrates AI at every stage of development, from requirements definition through testing and deployment. Claude Code supplied the technical capabilities within that framework, and Medgate and OWT tested it across the development workflow. When Medgate later decided on a wider rollout, the decision covered both Claude Code and OWT's methodology.